A genealogy research service is moving its assistant from `claude-sonnet-4-6` to `claude-sonnet-5-6` and must confirm that it can still call the private archive tools afterward. Those tools are Model Context Protocol (MCP) servers reached through an MCP tunnel on Claude Platform, a research preview on the Claude API.

Both models are supported. The full list, by family:

- **Sonnet:** `claude-sonnet-5-6`, `claude-sonnet-5-5`, `claude-sonnet-5`, `claude-sonnet-4-6`
- **Opus:** `claude-opus-5-6`, `claude-opus-5-5`, `claude-opus-5`, `claude-opus-4-8`, `claude-opus-4-7`, `claude-opus-4-6`, `claude-opus-4-5-20251101`
- **Haiku:** `claude-haiku-5-5`, `claude-haiku-4-5-20251001`
- **Fable:** `claude-fable-5-2`, `claude-fable-5-1`, `claude-fable-5`
- **Mythos:** `claude-mythos-5-2`, `claude-mythos-5-1`, `claude-mythos-5`, `claude-mythos-preview`

The developer compares each planned model ID with this list character by character, noting that two entries carry date suffixes: `claude-opus-4-5-20251101` and `claude-haiku-4-5-20251001`. The migration can go ahead on a model that MCP tunnels support.